`simple-icons` is an npm package that, according to S&P Global's funding-digest skill in the anthropics/financial-services repository, bundles 3,300+ brand SVGs. The skill says it works entirely offline, needing no API keys and making no network calls, and uses it as the first tier for company logos on the funding slide. It is installed together with `sharp`, which converts SVG to PNG:

```bash
npm install simple-icons sharp
```